**MCP client**

An MCP client is the component that lets an application communicate with an MCP server and use what that server offers. MCP is an open standard, and the client sits between the application's own code and the server, acting as a bridge. Through the client, server functionality such as tools becomes available to Claude and to other parts of the system. The Claude Academy course "Claude with Amazon Bedrock" builds one in Python for its command-line application.